The major version of the `Anthropic` package is what a developer changes to adopt a new Claude API version in C#. The Anthropic C# SDK sends requests under the API version that was current when its major version was released, so upgrading to a new major version is the way forward. A minor upgrade stays within the same major version and leaves the API version as it was. Version 13.0.0, for instance, is the first to use API version `2026-10-21`.